Definely's Claude marketplace listing suggests three uses for its MCP server. The first is catching broken links and inconsistencies in a contract. The second is explaining impacts clearly. The third, in the listing's words, is to "ground legal reasoning in contract topology, not just text", which contrasts the way a contract's parts connect with its wording alone. These uses are the listing's own presentation of the plugin.